Marisa runs a small architecture studio and keeps a note titled "how I sound" that she pastes into every drafting request. The note is vague, and she forgets to paste it half the time. She wants a lasting record of her writing habits.

The Claude Academy use case "Write in my voice" addresses this in Claude Cowork and is listed as taking about 10 minutes. Claude reads what she has written and describes her tone and style, and that profile is saved as a skill of her own named /my-voice. She builds /my-voice herself; it does not come ready-made.

She can begin with the prompt "Read my sent messages and tell me about my tone and writing style," using either connectors to her tools or a folder of exported writing samples.